The IT director of a medical clinic that follows HIPAA wants staff to have Claude read Outlook and SharePoint. The clinic plans to run Claude Desktop on third-party inference, and she must choose how to connect it.

She should use the local Microsoft 365 connector, which is built into the desktop app. The Anthropic-hosted Microsoft 365 server, called the remote connector, has not been evaluated for HIPAA compliance, so organizations that follow HIPAA use the local one instead.

The provider needs a separate check. Anthropic's BAA (business associate agreement) doesn't cover Claude Desktop on Claude Platform on AWS or Claude Models on Google Cloud (Anthropic managed), even with HIPAA readiness enabled. If the clinic uses either provider, PHI (protected health information) must be kept out of those sessions.